A product counsel asked Claude Cowork to "summarize this regulation" and got an abstract overview that never mentioned her products or any deadline. The fix lies in the prompt. With the regulation, product descriptions and policies in the working folder, she sends:

```
Read this regulation against our product descriptions and current policies. Draft the compliance brief: what changed from the prior rule, which provisions apply to us and why, and for each what we need to do and by when. Save it to the folder for product and compliance leads.
```

"Against our product descriptions and current policies" produces an applicability call that names her products. "What changed from the prior rule" skips what the company already complies with and puts new obligations at the top. "What we need to do and by when" turns each applicable provision into an owner-ready task with a deadline.